Kenji is starting an inventory company and has three wishes: a web interface on top of his agent, the ability to place reorders, and live phone calls with suppliers. Which are realistic? The launch-your-agent skill for Claude Code (anthropics/launch-your-agent) keeps hard limits on Claude Managed Agents separate from its own defaults. Live phone calls and sub-second latency are listed as hard limits. A UI on top of the agent is fine, and the skill treats it as the generated-interface extension. Actions that write or change something are possible even in the first version, v0, if the founder wants them, provided they are gated, using `always_ask` or a paper or sandbox variant. Drafts-first is the skill's recommendation, not a "never", so Kenji can request gated reorders from the start.